A travel app wants an itinerary with no fewer than two stops and no more than six. With structured outputs, the Claude API feature that shapes a reply to a JSON schema, a Ruby developer states that range on the line that declares the list field:

```ruby
class Stop < Anthropic::BaseModel
  required :city, String
end

class Itinerary < Anthropic::BaseModel
  required :stops, Anthropic::ArrayOf[Stop], min_items: 2, max_items: 6
end
```

The Claude Ruby SDK reads the bounds from the `min_items:` and `max_items:` keywords on `required` (or `optional`). They do not go inside the brackets of `Anthropic::ArrayOf`, which name the element type alone.